**When the reply stops being a plain string**

Kofi, a developer at a bike-rental company, has Python code that takes Claude's answer about the rental handbook and drops it straight into a chat bubble as one piece of text. He calls Claude through Google Cloud's Vertex AI and is about to add `"citations": { "enabled": True }` to the handbook's document block so riders can see sources.

His display code needs attention first. With Claude's citations feature enabled on a document, the response becomes more complex: instead of simple text, Claude returns structured content that includes citation information. For a PDF, each citation carries `cited_text`, `document_index`, `document_title`, `start_page_number` and `end_page_number`. Kofi should update his rendering to handle that structured content, showing the answer text and using the citation information to tell riders which part of the handbook supports it.